**How to Read an Enterprise Search Digest**

A digest from Anthropic's Enterprise Search plugin follows a template defined in its digest skill. Names that start with `~~` stand for connected tools.

```
# [Daily/Weekly] Digest — [Date or Date Range]

Sources scanned: ~~chat, ~~email, ~~cloud storage, [others]

## Action Items (X items)
- [ ] [Action item 1] — from [person], [source] ([date])
- [ ] [Action item 2] — from [person], [source] ([date])

## Decisions Made
- [Decision 1] — [context] ([source], [date])
- [Decision 2] — [context] ([source], [date])

## [Topic/Project Group 1]
[Activity summary with source attribution]

## [Topic/Project Group 2]
[Activity summary with source attribution]

## Mentions
- [Mention context] — [source] ([date])

## Documents Updated
- [Doc name] — [who modified, what changed] ([date])
```

1. **Check the header.** It gives the date or date range and lists the sources scanned. Look also for a note that a source could not be reached. When one fails, Claude is told to name it, list the sources that were included and build the best digest it can from those.
2. **Work through the checkboxes.** Each action item shows who it came from, in which source and when.
3. **Read Decisions Made.** The skill counts as decisions any conclusions reached in threads or emails, approvals or rejections, and changes of policy or direction.
4. **Scan the project groups.** Each one summarizes activity with source attribution.
5. **Review Mentions and Documents Updated.** Mentions are times you were referenced, along with discussions about your projects or areas. The skill's Updates category covers status changes on projects you follow, document updates in your domain and completed items you were waiting on.
6. **Finish with the stats.** The closing lines count action items, decisions, mentions and doc updates, then state the number of sources and the time range.